**Slow builds through bash block my whole turn**

*Hi all! My agent on `claude-sonnet-5-6` launches builds via the bash tool, and everything stalls for minutes. Is there a flag that makes bash return "running"?*

There isn't. Bash is an Anthropic-schema client tool, like the text editor, memory and computer use tools, and calls to these can't be async on the Messages API. Give the agent a custom tool for the slow commands, and declare the wait tool alongside it:

```json
"tools": [
  {
    "name": "run_build",
    "description": "Build one package. A build takes minutes.",
    "input_schema": { "type": "object", "properties": { "package": { "type": "string" } }, "required": ["package"] }
  },
  { "type": "wait_20261101", "name": "wait" }
]
```

Answer a `run_build` call immediately with a `tool_result` whose `status` is `"running"`. Send a second `tool_result` for the same call once the build ends.